**Q: What is Claude Tag, and do I have to mention it every time I want help?**

Claude Tag is an Anthropic product that lets you add Claude to a Slack channel, where it works alongside your team. You don't have to mention it every time, because there are two ways it responds. The first is direct: someone @-mentions Claude in Slack and it answers. The second is proactive, meaning Claude contributes without being tagged when it thinks it can be helpful. A team that adds Claude Tag to a channel can therefore call on it by name and can also expect it to join in on its own at times.